**Q: I've been comparing the tool names in the DevRev plugin for Claude. Am I right that tickets and enhancements each get three tools, but not the same three?**

Yes, that's correct. The DevRev plugin, which lets Claude work with a DevRev workspace, lists three ticket tools: `create_ticket`, `update_ticket` and `get_ticket`. It also lists three enhancement tools: `get_enhancement`, `update_enhancement` and `list_enhancements`. Both groups have a get tool and an update tool, and they differ in the third. Tickets have a create tool, while enhancements have a list tool. The plugin's listing in the Claude marketplace shows no list tool for tickets and no create tool for enhancements. Issues, by comparison, have four tools: `create_issue`, `update_issue`, `get_issue` and `list_issues`.